**My snapshot test of a Claude stream passes one run and fails the next. How many `ping` events should there be?**

*I record the event names from a streamed Messages API call and compare them against a fixture. The only thing that differs is a line called `ping`.*

There is no fixed count. A Claude Messages API event stream can contain any number of `ping` events, and they can be dispersed throughout the response, for example between a `content_block_start` and the first `content_block_delta`. Each one is a server-sent event (SSE) that looks like this:

```sse
event: ping
data: {"type": "ping"}
```

Filter `ping` out before comparing. What remains is the regular flow: `message_start`, the content blocks, one or more `message_delta` events, and `message_stop`. A test that expects zero pings, exactly one, or a ping at a set position asserts something the API doesn't promise.